Teams on Claude Models on Google Cloud (Anthropic managed) who want to run agent sessions on their own workers have to build the worker themselves, with code that calls the Environments Work endpoints. Availability there is beta, the same status as on Claude Platform on AWS and the Claude API. The feature offered on all three is Claude Managed Agents with self-hosted sandboxes.